A real estate site turns free-text listings into JSON records. Its OpenAI SDK code sets `response_format` to `json_object` and then parses the reply. Run against Claude, the call returns a 400 error.

The OpenAI SDK compatibility layer, which lets OpenAI clients call the Claude API, takes a single form of `response_format`: `json_schema` with `strict: true`. Anything else is rejected with a 400 error, including `json_object` and `text`. The developer therefore writes a schema for a listing record and turns `strict` on. That schema must respect the JSON Schema limitations of Claude's structured outputs feature.

Placement of explanatory text matters too. The layer ignores `response_format.json_schema.description`, so a note such as "One property listing" belongs in a `description` inside `schema`. A response ending with `finish_reason: "length"` may hold truncated or missing JSON and should be discarded.